An engineering manager watches her developers juggle several tickets at once with AI coding tools, and releases now go out without the checks by real users that they once had. She wonders whether she must slow the team down. Zain Lakhani, Pendo's Chief AI Officer, described this as the problem Pendo's Novus addresses. Product managers now code, he said, and developers ship so fast that a lot of code reaches production without the user acceptance testing it would have received before: "The velocity is there, but the feedback loop isn't keeping up." Pendo's approach is not to slow anyone down. In his words, it is to "keep going fast and we'll fix it right after," seeing how users respond and trying to optimize within minutes.